No additional setting has to be switched on before a Claude Enterprise organization can pull transcripts of Claude Tag sessions started in Slack, according to Anthropic. The beta, announced November 3, 2026, works with the key and scope the organization already uses for the Compliance API. That key is the existing Compliance Access Key, and the scope is `read:compliance_user_data`.